**Editor tab and sidebar conversations after a reload**

An editor tab and the sidebar are the two places the Claude Code chat panel can sit in VS Code, and they behave differently after a window reload or a VS Code restart. A conversation in an editor tab comes back with its tab. A sidebar conversation comes back only if you sent a message or Claude finished responding within the last 10 minutes. Otherwise, resume it yourself from **Session history** or the sessions list.